**Q: I assumed my MCP client declares its extensions once at startup and is done. Is that still right on protocol version `2026-07-28`?**

No. In Model Context Protocol version `2026-07-28` and later, the client advertises extension support within each request. The list goes in `params._meta`, under the key `io.modelcontextprotocol/clientCapabilities`, in its `extensions` field. This `tools/call` request advertises the UI extension:

```json
{
  "jsonrpc": "2.0",
  "id": 1,
  "method": "tools/call",
  "params": {
    "name": "get_weather",
    "arguments": {"location": "New York"},
    "_meta": {
      "io.modelcontextprotocol/protocolVersion": "2026-07-28",
      "io.modelcontextprotocol/clientCapabilities": {
        "extensions": {
          "io.modelcontextprotocol/ui": {
            "mimeTypes": ["text/html;profile=mcp-app"]
          }
        }
      },
      "io.modelcontextprotocol/clientInfo": {
        "name": "ExampleClient",
        "version": "1.0.0"
      }
    }
  }
}
```

What you remember matches `2025-11-25` and earlier, where clients list extensions in `params.capabilities.extensions` of the `initialize` request.